**I need to file a request for a Compliance API credential. Who do I send it to, and what should it specify?**

The recipient depends on the key type. A Compliance Access Key is created in claude.ai by a primary owner or an organization owner. A Console Admin API key is created by an organization admin on the Admin keys page of the Claude Console, `platform.claude.com/keys/admin-keys`.

If you're asking for a Compliance Access Key, state which organizations it must cover. A key's access is set when it is created, so that decision comes first. A new key covers one organization unless it is created at admin.claude.com. Say so in the request if your integration has to span several organizations.